**Reading a Slack channel's stored Claude Tag settings from Python**

To see the `enabled` value stored on a Slack channel, a Claude Enterprise developer needs the channel's `slch_` ID and an Enterprise Admin API key placed in `ANTHROPIC_API_KEY`. This read covers stored settings, so inherited ones are `null` in the JSON. The beta Claude Tag API exposes it in Python as the `retrieve` method on `slack_channels`:

```python
client = anthropic.Anthropic()

channel = client.beta.organization.claude_tag.slack_channels.retrieve(
    "slch_011CZkZmRt4vNq8sHbYw2KdX"
)

print(channel.settings.enabled)
```